Warnings about a deprecated model or a deprecated `thinking` setting follow their own path in the Anthropic TypeScript SDK. Lowering the log level doesn't hide them, not even the quietest level, `'off'`, which otherwise shows no log messages. Configuring a custom logger doesn't redirect them either. If you're looking for where these two kinds of warning end up, the SDK emits them with `console.warn`.